Luis manages supplier contracts for a retailer. Most were signed a while ago, and during onboarding he couldn't point to a single clause about AI. He asks whether silence in a contract is really a problem. The cold-start-interview skill of the ai-governance-legal plugin, in Anthropic's claude-for-legal repository, treats missing vendor AI terms as a gap for Claude to flag without softening.

Its warning is that the vendor agreements may have no AI-specific provisions, "which means your vendors can train on your data, change their models without notice, and disclaim all liability for AI errors." The suggested step is tied to timing: "Worth reviewing the next renewal." When an agreement with AI provisions does arrive, Luis can run `/ai-governance-legal:vendor-ai-review` to check it against his team's training-on-data, liability and model-change positions.